Keeping a Claude Enterprise (claude.ai) group's roster in step with a team list takes three kinds of Claude Admin API request. Start by reading the current roster with `GET /v1/organizations/rbac_groups/{rbac_group_id}/members`. Anyone missing is added through a `POST` to that same path. Anyone who no longer belongs is taken out with `DELETE /v1/organizations/rbac_groups/{rbac_group_id}/members/{user_id}`, which identifies both the group and the person in the URL.